An internal onboarding bot for machine-learning engineers has a long paragraph in its prompt: search only our docs and the preprint site, assume a US Pacific audience, skip the ad server, and keep pages short. Its maintainer would rather have these as settings.

Claude Managed Agents configures `web_search` and `web_fetch` through per-tool `configs` entries in the `agent_toolset_20260401` toolset:

```json
{
  "type": "agent_toolset_20260401",
  "default_config": { "permission_policy": { "type": "auto" } },
  "configs": [
    {
      "type": "web_search",
      "name": "web_search",
      "enabled": true,
      "allowed_domains": ["docs.example.com", "arxiv.org"],
      "user_location": { "type": "approximate", "country": "US", "timezone": "America/Los_Angeles" }
    },
    {
      "type": "web_fetch",
      "name": "web_fetch",
      "enabled": true,
      "blocked_domains": ["ads.example.com"],
      "max_content_tokens": 50000
    }
  ]
}
```

The search entry limits results to two hosts and gives an approximate location. The fetch entry blocks one host and caps fetched text at 50000 tokens; binary content such as PDFs is not capped. `default_config` sets `auto` as the toolset's permission policy. One entry takes `allowed_domains` or `blocked_domains`, never both.